A request in Claude Code to review a PR, or to check what a pull request introduced, can be answered with Codacy data added to the review. Quality issues, security findings, coverage, and duplication are the kinds of data brought in. Within the Codacy plugin, the skill meant for such requests is called `codacy-code-review`.